**Claude Tag API base path and headers**

Paths in the Claude Tag API start with `https://api.anthropic.com/v1/organizations/claude_tag`. Requests carry three headers: `x-api-key` with the API key, `anthropic-version: 2026-10-21`, and `anthropic-beta: experimental-claude-tag-2026-10-21`. A POST request with a JSON body adds `content-type: application/json`. The API is a beta for Claude Enterprise organizations. In this curl example, `CHANNEL_ID` holds the `slch_` ID of a Slack channel that is already set up:

```bash
curl -X POST \
  "https://api.anthropic.com/v1/organizations/claude_tag/slack_channels/$CHANNEL_ID" \
  -H "content-type: application/json" \
  -H "x-api-key: $ANTHROPIC_API_KEY" \
  -H "anthropic-version: 2026-10-21" \
  -H "anthropic-beta: experimental-claude-tag-2026-10-21" \
  -d '{"settings": {"enabled": false}}'
```